The competitive-brief skill in Anthropic's product-management plugin poses four questions under Opportunities and four under Threats. Opportunities asks about gaps in competitor offerings that could be exploited, what customers ask for that no one provides well, competitor bets the team disagrees with, and market shifts that could advantage the team's approach. Threats asks where competitors are investing heavily, which competitive moves could disrupt the team's position, where the team is most vulnerable, and what a "nightmare scenario" competitive move would look like.